**Decision guide: where should a sandbox's Claude API call go?**

In Claude Managed Agents (beta), the Claude API rejects some calls from code in a `limited` cloud sandbox. Once a call is marked for migration, its purpose decides its new home.

**Does the agent need the result during the session?** Make the call from a custom tool that your own application runs. Keep the tool narrow and have your application check its input.

**Does the call hand work from one agent to another?** Multiagent orchestration can take its place on two conditions. The agents must be able to run in the session's organization (the organization that runs the session), and it must be safe for them to share one sandbox, its files and its vault credentials. If either condition fails, pick a different option from this guide.

**Does the call come from a self-hosted worker?** Run the worker on your own infrastructure.

**Is it anything else?** Make it from your own machine, your CI or your servers. Calls that save vault credentials belong here.

**Is the call impossible to move?** When sandbox code has to use another organization's credentials, check whether you can add that organization to your trusted organizations. Its access tokens and API keys then work in your sandboxes the way the session organization's do. Trust does not cover calls that fail with a key from any organization, nor calls that trigger a Claude Code routine in another organization, trusted or not. Those still have to move.

One shortcut is ruled out on every branch: swapping another organization's key for an API key or access token from the session's organization. Calls that sandbox code makes with such a credential escape the agent's tool settings, approvals and budget.